Priya builds a chat assistant for a logistics firm. Each time someone wants it to read from a new database or call a new internal service, she writes another one-off adapter, and none of them share a design. She wants one consistent way to hand the model the information it lacks.

The Model Context Protocol (MCP) fits this need. MCP is an open protocol for integrating LLM applications with external data sources and tools. Instead of inventing a fresh connection style for every system, Priya can use the standardized approach that MCP defines for linking a language model to the context it needs. The protocol is not limited to chat interfaces like hers. The same standard applies to someone building an AI-powered IDE or putting together a custom AI workflow.